Fetching an image or other file out of a TypeScript Agent SDK session's filesystem takes one call, with the path resolved against `cwd`. Binary content calls for `{ encoding: 'base64' }`. Reads are capped at 1 MB unless `{ maxBytes }` changes the limit, and 10 MB is the most allowed. A `null` result can mean denied permission, a missing file or a transport error; success gives an `SDKControlReadFileResponse`. This is `Query.readFile()`, which needs TypeScript SDK v0.2.121 or later.

```typescript
// q is the Query object returned by query()
const file = await q.readFile("diagram.png", { encoding: "base64" });
if (file === null) {
  console.log("Denied, missing, or transport error");
}
```